Priyanka tests developer tooling for a small consultancy. One afternoon, while poking at Claude Code in her terminal, she noticed behavior that looked like a real security hole. Her first instinct was to draft a post for the team chat and then hunt for an email address belonging to someone at Anthropic, but she had no idea whether such a message would reach the people who handle these things.

The channel she needs is HackerOne. Anthropic runs its security program on that platform, so a vulnerability found in Claude Code goes to Anthropic through HackerOne. Rather than guessing at a contact, Priyanka should write up what she observed and submit it through the HackerOne reporting form that Anthropic provides for vulnerability reports, which places her finding inside the program Anthropic uses to manage security.